# Runbook: moving a nightly batch pipeline to the 5.6 models

This runbook covers a pipeline that writes long reports with Claude Opus 5.6 and extracts JSON with Claude Sonnet 5.6.

**Step 1. Confirm the baseline.** Opus 5.6 is the current Opus and the default Claude model. Thinking is always on, default effort is `medium`, context is 1M tokens and max output is 128K. Pricing matches Claude Opus 5.5: $4 / $20 per million input / output tokens, with cache reads at $0.20.

**Step 2. Check retention.** Opus 5.6 requires 30-day data retention unless Anthropic has authorized the organization to use it with zero data retention. Sonnet 5.6 has no such requirement, and that is its one exception to the Opus 5.6 list of changes.

**Step 3. Remove dependencies on missing features.** Neither model has 300K batch output, so split any job sized for it. Neither has fast mode unless the docs list it. The `computer_20251124` computer use tool is unavailable on both, even on Amazon Bedrock.

**Step 4. Handle new response behavior.** On both models, structured outputs and strict tools can stop with `schema_enforcement_failed`, so the extractor needs a branch for it. Thinking text requested with `display: "summarized"` arrives only when the thinking block ends. The history-editing check, which concerns edits to earlier turns of a conversation, is enforced for every account.

**Step 5. Review retries.** Thinking blocks (the reasoning parts of a response) from either model don't carry to earlier models. They also work only in the account that produced them or one linked to it. A retry on an older model or an unlinked account can't rely on them.